**Familiar headers and flags, and what replaces them on Claude Models on Google Cloud (Anthropic managed)**

Request bodies on this platform match the Claude API's, but addressing and authentication don't. The differences show most clearly for callers that work without an SDK: raw HTTP code and the `ant` CLI.

| Goal | Doesn't work here | Use instead |
|---|---|---|
| Authenticate a raw request | `x-api-key` | `Authorization: Bearer <Google access token>` |
| Name the workspace in a raw request | `anthropic-workspace-id` | The URL, which contains the workspace ID |
| Name the workspace in `ant` | `ANTHROPIC_WORKSPACE_ID`, `--workspace-id` | `ANTHROPIC_GOOGLE_CLOUD_WORKSPACE_ID`, `--google-cloud-workspace-id` |
| Change the URL in `ant` | `--base-url`, `ANTHROPIC_BASE_URL` | `--google-cloud-base-url`, `ANTHROPIC_GOOGLE_CLOUD_BASE_URL` |

The entries in the middle column fail in different ways. `ANTHROPIC_WORKSPACE_ID` and `--workspace-id` make `ant` send a header that the platform refuses, so they have to be removed. `--base-url` and `ANTHROPIC_BASE_URL` are simply not used. One subcommand, `ant beta:worker`, is unsupported.

For raw HTTP, the URL itself should be copied from the platform's docs page, and the request should carry neither `x-api-key` nor `anthropic-workspace-id`.

Some requests involve no workspace at all. Paths starting with `/v1/organizations/` are organization-level routes, and `/v1/user_profiles` holds the user profile routes. A workspace ID isn't needed for either group.

The URL override for `ant` deserves care. Whichever address is given through `--google-cloud-base-url` or `ANTHROPIC_GOOGLE_CLOUD_BASE_URL` is handed the Google token along with the request. When the variable lingers in a shell for no current reason, unset it.